Building a Claude Code channel that Claude can answer through follows a fixed order in TypeScript: create the MCP server, register its tool handlers, then connect over stdio. At creation, the server announces that it is a channel, announces that it offers tools, and tells Claude to reply using the `chat_id` from the inbound `<channel>` tag. All three go into `new Server(...)`:

```ts
const mcp = new Server({ name: 'webhook', version: '0.0.1' }, {
  capabilities: { experimental: { 'claude/channel': {} }, tools: {} },
  instructions: 'Messages arrive as <channel source="webhook" chat_id="...">. Reply with the reply tool, passing the chat_id from the tag.',
})
```

The last step is `await mcp.connect(new StdioServerTransport())`. On Team and Enterprise, this research-preview feature requires explicit enablement by the organization.